# Pairing session: making a streaming agent survive a dropped connection

*Two developers are working on a TypeScript agent that uses `@anthropic-ai/sdk`.*

**Ines:** Walk me through the current version.

**Raj:** It's `client.beta.messages.toolRunner` with `claude-opus-5-6`, `max_tokens: 64000` and `stream: true`. The outer `for await` gives me a `messageStream` for every runner iteration, and the inner one gives me its events. On `content_block_delta` I print `event.delta.text` for a `text_delta` and `event.delta.partial_json` for an `input_json_delta`. Those tool-input fragments show up right away because the tool sets `eager_input_streaming: true`.

**Ines:** And when the network cuts out mid-stream?

**Raj:** It throws. I planned to catch everything and loop over `runner` again.

**Ines:** A consumed runner can't be iterated again, so you need a fresh one. Spread `runner.params` into it. That object has the conversation up to now, and the failed turn was never added, so tools that already finished won't be called twice.

**Raj:** Do I retry every error?

**Ines:** Only two cases: the dropped connection and tool-input JSON the SDK couldn't parse. Neither is an `Anthropic.APIError`. Anything that is one gets rethrown, along with any error you threw on purpose for a truncated input.

**Raj:** That could spin forever on a dead network.

**Ines:** Cap it, and count only failures in a row. Reset after each completed turn.

```typescript
class TruncatedToolInput extends Error {}

let runner = client.beta.messages.toolRunner({
  model: "claude-opus-5-6",
  max_tokens: 64000,
  tools: [getWeather],
  messages,
  stream: true,
});

for (let attempt = 0; ; attempt++) {
  try {
    for await (const messageStream of runner) {
      for await (const event of messageStream) {
        // text_delta and input_json_delta handling
      }
      const message = await messageStream.finalMessage();
      attempt = 0;
      // stop_reason checks on message go here
    }
    break;
  } catch (err) {
    if (err instanceof Anthropic.APIError || err instanceof TruncatedToolInput || attempt >= 2) {
      throw err;
    }
    runner = client.beta.messages.toolRunner({ ...runner.params });
  }
}
```

**Raj:** So `runner` has to be declared with `let`, and the handler gives up once `attempt` reaches 2.